**Q: My audit of the single-agent-loop-kit support-desk example suggested diagnostics could be folded if the log fetch were trimmed. That seems defensible to me. Is it?**

It is, and the answer key in anthropics/single-agent-loop-kit says so. The planted verdict for the `diagnostics` subagent is `as-tool`, which rests on the 900-line device log it downloads on every call. The key names this as the one verdict with a fair alternative: if `fetch_device_logs` returned only the ERR lines, the big read would disappear and `diagnostics` would be a `fold`.

In the key's words, "An audit that raises that as an open question has done well." The example still keeps `diagnostics` as `as-tool`, so that the path of calling a subagent as a tool is covered too.